**Why is there a Notion plugin as well as a Notion connector?**

*Setting up Notion in Claude Tag. Connector plus plugin? Seems redundant.*

They do different jobs, so use both. The connector holds Claude's Notion credential and calls Notion's HTTP API. The Notion plugin, which comes from Anthropic's plugin marketplace, is what lets Claude know how to call that API. Getting the plugin is usually part of adding the connector: if the connect form offers to include the Notion plugin, leave that box selected. If the form makes no such offer, add the plugin on the Skills and plugins tab of the Claude Tag settings.